Sometimes an organization-owned Plugin carries an installation setting (the setting that says which members it is for) that is no longer wanted, either at the level of the whole organization or for a particular RBAC Group. Clearing that Plugin's own setting through the Claude platform's organization Plugins API takes a DELETE request, and the endpoint is named Remove Plugin Installation Setting:

```
DELETE /v1/organizations/plugins/{plugin_id}/installation_settings/{target}
```